**We're on a Team plan and connecting an internal tool to Claude as a custom connector. Should we use request headers or OAuth?**

Decide by how the tool identifies callers. Request headers are fixed values that Claude sends on every request to the Model Context Protocol (MCP) server, and they suit services that take one fixed credential, such as an internal tool or a service account. On a Team or Enterprise plan, everyone in the organization uses that same credential.

If each person needs to sign in with their own account, choose OAuth in the **Add custom connector** dialog instead. So a tool with a single service key fits request headers, and a tool with individual logins fits OAuth.